**`instructions` in Update Bundle**

`instructions` is an optional body parameter, a string or null, of the Claude API's beta Claude Tag Update Bundle endpoint. It holds instructions for Claude, up to 10,000 bytes in UTF-8, that are added to the instructions of every session that can use the Bundle. Null or an empty string clears them. Sessions already running keep the instructions they started with. A Bundle is a named set of access for Claude in a Slack channel or workspace.

```json
{ "instructions": "Reply in short paragraphs." }
```